**I've had my dev connector in Claude for ages. I just added `frameDomains` to my MCP App, and Claude never asks me to allow the origins. Is my declaration wrong?**

The connector's age could be the cause. A connector that was added to Claude many months ago may not count as custom for embedded sites, the websites an MCP App loads in an `<iframe>` inside its view. If Claude doesn't ask you to allow the origins, remove the connector and add it again.

A missing prompt has another possible explanation. For custom connectors, embedded sites are available to a limited set of organizations and not in every conversation, and where they aren't available Claude usually doesn't ask the user to allow the origins.